**Matching new API error codes to Java SDK versions**

Error handling code written with the Anthropic Java SDK had four more codes to recognize after three December 2026 releases. For message creation, the 2026-12-21 release (3.26.0) introduced `cmek_not_approved`. The 2026-12-18 release (3.25.0) introduced `schema_compilation_rate_limit_exceeded`. The 2026-12-16 release numbered 3.24.0 introduced a pair of codes, `organization_mcp_servers_disabled` and `organization_media_urls_disabled`.